**Q: I've turned off telemetry in Claude Code, and I assume that means Monitor won't run. Is that right?**

That assumption is wrong for Claude Code 2.1.310 or later. According to Anthropic's changelog, the Monitor tool and plugin monitors work when telemetry is disabled, and also when nonessential traffic is disabled. Monitor is the tool that lets Claude run a command in the background and receive each output line as it appears, which is how Claude watches logs and status while they change. You don't have to switch telemetry or nonessential traffic back on to use it. The condition to check is the version number: this behavior needs Claude Code 2.1.310 or a newer release.